Priya maintains an in-house MCP server, a program that offers tools to Claude Code over the Model Context Protocol. She wants her server to know how Claude Code is handling its tools at the moment it asks for the list, and so far she has had teammates flip a flag by hand.

Claude Code v2.1.333 or later can report this itself. With `CLAUDE_CODE_MCP_TOOL_DISCOVERY` set to `1`, it tells most MCP servers when tool search or Code Mode is on. The signal arrives as the keys `com.anthropic/tool-search` and `com.anthropic/code-mode` in the `_meta` of `tools/list` requests.

```bash
export CLAUDE_CODE_MCP_TOOL_DISCOVERY=1
claude
```

Claude Code can send these keys by default, so a value of `0` is how Priya omits them. The variable is ignored in project and local settings, which is why she exports it in her shell.